Mem's listing in the Claude Marketplace suggests seven uses for the AI notebook when it is connected to Claude. They are synthesizing and pulling action items from meeting notes, deep research, personal knowledge management (PKM), knowledge repository building, task management, prioritization, and content development.